Engineers, PMs and designers who want to build side by side with agents get a single shared space and context in one feature of an AI coding platform sold through Claude Marketplace. The workspace holds multiple agents and multiple teammates. The feature is called Projects, and the platform it belongs to is Grok Build.